Do you have ZDR (zero data retention), or do you reach Claude through a cloud platform? If either is true, switching your Messages API requests to Claude Opus 5.6 involves more than code edits. No starting model is exempt, not even Claude Opus 5.5. You need to meet Claude Opus 5.6's data retention requirement as part of the migration.